Property and location intelligence can be reached from within Claude through a marketplace entry published under the name Cotality. That entry is Cotality's MCP server, and its listing in the Claude marketplace describes the work as happening "all here in Claude". Someone looking for Cotality's property data in Claude would find it at this listing, which offers an "Add to Claude" button.